Resumption tokens are what the Messages API hands back when it pauses a turn in the Resumable Messages beta, which runs on select models such as Claude Opus 5.5. The client keeps the token and sends it with the complete blocks to continue the turn. Because the client is the holder, a pause adds no retention under zero data retention (ZDR). Holding the token gives no view of its contents: it is opaque, and the output in it can't be read. The model's own data retention requirements still apply.